compare-etsy-shops is one of the skills in Competitor Shop Tracker for Etsy, a plugin in the Claude marketplace. It compares an Etsy shop with one or more competitors on four points: public figures, most viewed listings, prices and categories. According to its description, the skill should be used when a seller asks to analyze a shop, compare shops or find competitors.